Token rotation needs no handling in application code for a SPIFFE workload using file-based authentication to the Claude API. Before the Anthropic access token expires, the SDK obtains a new one on its own. Each of those exchanges reads the JWT-SVID identity token from the file again, so the latest one written by spiffe-helper is always presented. The SDK finds that file through `ANTHROPIC_IDENTITY_TOKEN_FILE`.